**Claude iPhone widget: what do the buttons do?**

The Claude widget, part of Claude for iOS on iOS 18 and above, has three buttons and gives quick access to chat and voice features from the Home Screen or Today View. Tapping the chat button begins a new conversation with Claude. The microphone button opens the app instantly in dictation mode, so you can start speaking right away. With the camera button, you take a photo and share it with Claude for analysis. Interactions started from the widget count toward your usage limit.